A limiter type that was just cleared vanishes from the response to a Claude workspace rate limit update instead of reappearing with its inherited value. Take a workspace with two overrides on the Claude Opus 5.5 group: one request sets `requests_per_minute` to 2000 and clears `input_tokens_per_minute`. What comes back is only `requests_per_minute`, with `value` 2000, `org_limit` 4000 and source `workspace`. Clearing the last override would leave nothing listed. The field behaving this way is `limits` in the Rate Limits API (Admin API) update response; Claude Platform on AWS has no such update.